**Continue in project** and **Move to project** are the two menu options for bringing an existing session's work into a Claude Code project. A project, part of the Projects public beta, is one conversation where Claude coordinates related work through threads. Look for either option in the session's sidebar menu or its **Move** submenu. Team and Enterprise plans don't show **Continue in project**. On Team, use **Move to project** for a cloud session instead. On Enterprise, you bring the session's work into the project yourself.